# Two lookups at client creation: credentials and region on Claude Platform on AWS

The SDK client for Claude Platform on AWS (in beta) has to settle two questions: which credential to use, and which AWS region to target. Option names below are the Python ones.

## Credential order

Whatever you pass when creating the client outranks the environment. The full order is:

1. `api_key`, sent in an `Authorization: Bearer` header
2. `aws_access_key` with `aws_secret_key`, used for AWS Signature Version 4 (SigV4) request signing
3. `aws_profile`, which signs with SigV4 using a named profile
4. The `ANTHROPIC_AWS_API_KEY` environment variable, sent in an `Authorization: Bearer` header
5. The default AWS credential provider chain, with SigV4

Steps 4 and 5 deserve attention: an exported `ANTHROPIC_AWS_API_KEY` takes effect ahead of anything the default chain could find.

## Region order

An explicit `aws_region` settles the matter. Without it, the client reads `AWS_REGION`. All SDKs other than Java try `AWS_DEFAULT_REGION` next, and TypeScript and Rust go one step further to the AWS config file.

Java follows its own path. It consults the environment only when you call `AwsBackend.fromEnv()`, which relies on the default AWS Region provider chain. That chain also looks in the AWS config file and EC2 instance metadata.

## When the search comes up empty

A region serves two purposes: SigV4 signing and construction of the base URL. No default region exists, so a client that needs one and finds none fails with an error. One configuration needs no region at all: an API key combined with a base URL in the `ANTHROPIC_AWS_BASE_URL` environment variable.